**Live attendee count and chat-permission changes in a Zoom webinar, Meeting Web SDK. Which events?**

For the count, subscribe to `webinar-attendee-status`, which fires when the attendee count updates and carries the number in `payload.attendeeCount`. For chat, subscribe to `webinar-allow-attendee-chat`, which fires when the webinar's chat permissions change. Both appear among the webinar-specific events in the Zoom plugin's Meeting SDK webinars reference, and both are registered with `client.on(...)` on the client created by `ZoomMtgEmbedded.createClient()`.

```javascript
client.on('webinar-allow-attendee-chat', (payload) => {
  // Chat permissions changed
});

client.on('webinar-attendee-status', (payload) => {
  // Attendee count updated
  console.log('Attendees:', payload.attendeeCount);
});
```